A contractor named Tomasz is building a small internal tool for a publishing house. It should pull the warnings, questions and requests that Anthropic sends to the company. Before he writes any code, the IT lead wants a ticket that states exactly which credential the tool needs.

The tool will call List Review Notices, `GET /v1/compliance/review/notices`, which is part of the beta Compliance API on the Claude API. An Admin API key with the `read:compliance_review_cases` scope can call this endpoint, so the ticket should name both the key type (Admin API key) and that scope.

The key also determines the results. Tomasz sees notices for the organizations that the key can reach, and a notice is returned only when the key can read every case listed in its `case_ids`.